Nokuthula coordinates volunteers for a food bank, and people join and leave her teams every month. She is considering a Claude plugin for team notes and wants to know whether its tools touch on group membership at all.

She can check the tool list for Jetpost, the Claude marketplace plugin she has in mind. Nine of the listed tools name workspaces, members, invitations or profiles:

```
create_workspace
get_workspace
invite_to_workspace
join_workspace
leave_workspace
list_members
get_invite_link
cancel_invitations
get_profile
```

The listing explains what workspaces and permissions are for: organizing notes by team, controlling who can view, comment or edit, and seeing whether the user, a teammate or an agent wrote something. For Nokuthula's rotating roster, the names to notice are `invite_to_workspace`, `join_workspace`, `leave_workspace`, `list_members`, `get_invite_link` and `cancel_invitations`.